A wiki page at a sports statistics company asks colleagues not to schedule anything on "the agent machines," and the developer wants something firmer than a polite note. The company runs self-hosted Claude Managed Agents with sandboxes under `runc`, the standard container runtime, because its nodes can run neither gVisor nor Kata.

Kubernetes can enforce the rule. Every sandbox node gets one label and one taint:

```text
label: cma.anthropic.com/sandbox-node=true
taint: cma.anthropic.com/sandbox-node=true:NoSchedule
```

The taint is what keeps other pods away from the node. The label is what the `runc` RuntimeClass, which selects the runtime and nodes for sandbox pods, matches in its `nodeSelector`. Reserved nodes are a requirement of this setup. Agents' commands share the node's kernel under `runc`, so a kernel flaw can expose the node and every pod running on it.